**Review notes on a team's Claude API reference list**

A pull request adds a list of documentation links for engineers who work with the Claude API. The reviewer left four comments.

*The two Fable entries are merged.* The list has a single line for "Fable", yet the versions have separate pages. Claude Fable 5 and Claude Mythos 5 are introduced at `https://platform.claude.com/docs/en/about-claude/models/introducing-claude-fable-5.md`, with capabilities, API changes and availability stages. For Claude Fable 5.2 and Claude Mythos 5.2, link `https://platform.claude.com/docs/en/models/fable-5-2/whats-new-fable-5-2.md`, which has their capabilities, API changes and availability.

*The migration link is mislabelled.* It reads "upgrade steps for all models". What `https://platform.claude.com/docs/en/about-claude/models/migration-guide.md` offers is a list of per-model guides. The label should tell readers to continue to the guide for their target model.

*Prompting guidance is missing.* Add `https://platform.claude.com/docs/en/build-with-claude/prompt-engineering/prompting-claude-fable-5-2.md`. It applies to Claude Fable 5.2 and Claude Mythos 5.2, and it includes prompt text plus an order for applying the advice. Its subjects are subagents, approvals, code ownership, progress updates, early stopping, effort, built-up caution, reports and refusals, and instructions and harnesses that were written for earlier models.

*Nothing shows when something changed.* The Claude Platform release notes at `https://platform.claude.com/docs/en/release-notes/overview.md` fill that gap. Their entries carry dates and record new or altered models, features, parameters and defaults.